**Q: I've written an MCP config for my Claude Code plugin and want to try it on my machine before anyone else sees it. What order should I do things in?**

The mcp-integration skill in the plugin-dev plugin (anthropics/claude-plugins-official) gives a five-step local testing procedure for a plugin's MCP (Model Context Protocol) server:

1. Configure the server in `.mcp.json`.
2. Install the plugin locally (`.claude-plugin/`).
3. Run `/mcp`, the Claude Code command that lists MCP servers, to verify that yours appears.
4. Test tool calls in your commands.
5. Check the `claude --debug` logs for connection issues.

The `/mcp` check comes before the tool calls, so you confirm the server is present before exercising what it offers.